The `false-positive-filtering-instructions` input belongs to the Claude Code Security Reviewer, a GitHub Action in the repository anthropics/claude-code-security-review that uses Claude to analyze code changes for security vulnerabilities. Through this input, an organization supplies its own criteria for filtering out false positives, meaning reported findings that are not real vulnerabilities. The action's documentation explains the reason for it: every organization has unique security requirements, technology stacks and threat models, and custom instructions tailor the security analysis to them.

```yaml
- uses: anthropics/claude-code-security-review@main
  with:
    false-positive-filtering-instructions: .github/false-positive-filtering.txt
```